**Reading a Claude API cost report across several pages**

Get Cost By Dimension returns every combination of the grouped dimensions, spread over pages, so a large report takes more than one request. To move forward, read `next_page` from the response just received. Its value is an opaque cursor, not a page number, and it goes into the `page` query parameter of the next call to `GET /v1/organizations/analytics/cost`. The endpoint is in beta and answers organizations with HIPAA readiness enabled with a 400 error.

```http
GET /v1/organizations/analytics/cost?starting_at=2026-09-01T00:00:00Z&group_by[]=session_id&page=<next_page>
anthropic-beta: analytics-usage-cost-2026-08-24
```